**Can I add memories to a memory store through Google Cloud?**

*We run our Claude workloads on Google Cloud. Do I still have to send memory writes to api.anthropic.com?*

No. The Claude API's Create a Memory endpoint, `POST /v1/memory_stores/{memory_store_id}/memories`, is also reachable through Google Cloud (Anthropic managed). A memory is a text document stored at a path inside a memory store, and this endpoint adds a new one. When you call it through Google Cloud (Anthropic managed), the request goes to the host `claude.googleapis.com` in place of `api.anthropic.com`. The URL on that host also carries your Google Cloud project and workspace ID ahead of the API path. Because this is a beta endpoint, include the header `anthropic-beta: agent-memory-2026-07-22` with the request.